**Chat history key in Claude for M365**

Claude for M365, the Claude add-in for Office apps, files every conversation against three values: a user identity, an organization, and the Office app where the conversation was created. The history list compares these values with the session in use and shows a conversation only when all three match. Every Claude for M365 add-in on a device, whether a store listing, an enterprise sideload, or a custom manifest, reads and writes one browser store. That shared store does not give them one shared history list.